From 3-4 hours down to under 2 hours: that is the change in home visit report writing time that social workers reported, a reduction of 50%, with savings reaching as high as 75% for some. These self-reported results appear in Anthropic's customer case study, and they come from social workers using the Claude-powered AI tools of Binti, a technology company that serves child welfare agencies.